**What does a minimal long-running worker for a self-hosted Managed Agents sandbox look like in TypeScript?**

Use `EnvironmentWorker` from the SDK's beta helpers. It polls Anthropic's work queue and executes tools on your machine for an environment with `config.type: "self_hosted"`. The environment key goes to the client as `authToken` and also to the worker.

```typescript
import Anthropic from "@anthropic-ai/sdk";
import { EnvironmentWorker } from "@anthropic-ai/sdk/helpers/beta/environments";

const environmentKey = process.env.ANTHROPIC_ENVIRONMENT_KEY!;
const environmentId = process.env.ANTHROPIC_ENVIRONMENT_ID!;
const client = new Anthropic({ authToken: environmentKey });
const ctrl = new AbortController();

await new EnvironmentWorker({
  client,
  environmentId,
  environmentKey,
  workdir: "/workspace",
  signal: ctrl.signal
}).run();
```

You generate the key in the Console, on the environment's page. `.run()` is the always-on loop and keeps going until it is cancelled.